**My Claude Code hook opens the transcript file to grab Claude's last reply, but sometimes the reply just isn't in there. Is that a bug?**

No, that lag can happen. The `transcript_path` field in the hook's JSON input gives the path to the conversation JSON, but when a hook fires, the file may not yet contain the most recent messages of the current turn. Reading the end of the transcript is therefore an unreliable way to get the reply Claude has just written.

The `Stop` and `SubagentStop` events provide a `last_assistant_message` field for this purpose. Attach your hook to one of those events and read the turn's final assistant text from that field in place of the transcript file.